**Daily spend per project, possible?**

Yes. In a Usage and Cost Analytics API report grouped by project or project tag (a label on a claude.ai project), set `time_bucket_width` to `1d` and each day gets separate rows. With the Python SDK:

```python
client = anthropic.Anthropic()

rows = client.beta.organization.analytics.cost.list(
    starting_at="2026-11-01T00:00:00Z",
    ending_at="2026-12-01T00:00:00Z",
    group_by=["claude_project_id"],
    time_bucket_width="1d",
    limit=1000,
)
```

The parameter is `timeBucketWidth` in the Java and PHP SDKs and `TimeBucketWidth` in C# and Go. A daily report can span up to 31 days, so one request handles a full month. Grouping by project or project tag is in beta and requires a Claude Enterprise organization with access to project tags.